When a gateway or proxy rewrites a streaming response, a second attempt would pass through it and come back altered identically, so retrying gains nothing. Claude Code, from v2.1.208 onward, skips its automatic retries on those grounds for one specific case: a streaming response from Amazon Bedrock whose content-type is unexpected.